`page` replaces `after_id` and `before_id` on three families of Claude Platform Compliance API endpoints: directory, project, and session. Together they cover organizations, users, roles, role permissions, groups, group members, projects, project attachments, local and remote sessions, and session messages. The token is opaque. A malformed one returns a 400 `invalid_request_error`, just as a malformed `after_id` or `before_id` does, with a message specific to the endpoint that received it.